Debugging truncated JSON from Claude Sonnet 5 means setting aside some Claude API advice that was written for models later than Claude 5.5. The suggestion to leave room for twice the output doesn't describe this model. Neither do the remarks on stopping before the limit and on output that the response doesn't return. All three appear under "The JSON is cut off" in structured outputs troubleshooting, and they equally don't describe Claude Mythos Preview or any other model with a version number of 5.5 or lower.